**The tax-season-organizer skill talks about two profit numbers, "YTD" and "annualized." What's the difference, and why bother with both?**

In this skill from Anthropic's Small Business plugin, YTD (year-to-date) net profit is what the books show from January 1 through the end of the last completed quarter, and it is a fact. Annualized net profit projects that figure across the full year and is only ever an estimate:

```
annualized_net = YTD_net ÷ months_elapsed × 12
```

The skill warns that mixing them up is the easiest way to hand an owner a wrong figure, so Claude is told to show both, always labeled, as in the skill's example:

```
YTD net profit (Jan 1 – Jun 30):   USD 64,000   actual, from the books
Annualized net profit:            USD 128,000   projected, YTD ÷ 6 months × 12
```